**Hypothetically, someone deletes the KMS key our default workspace uses. How long until organization webhooks recover?**

They don't recover. For organization webhooks on the Claude API (beta), deleting a customer-managed encryption key that your endpoints depend on makes every key-related failure permanent. Deliveries of all event types to dependent endpoints keep failing, and so do get and delete requests for those endpoints. List requests fail for good if any endpoint depends on the key, and the failures of create, update, and replace-secret requests are permanent too. You also can't create another endpoint, so starting fresh isn't a way out. An endpoint depends on the key once the key encrypts any of its values: `name`, `description`, or the signing secret.